**Q: When the code-modernization plugin rewrites a module, does it rerun the entire test suite after every fix?**

No. Step 3 of the `modernize-transform` command in the code-modernization plugin for Claude Code is titled "Prove it, and prove the proof can fail", and it tells Claude to run only the transformed module's tests while iterating. Claude changes into `modernized/$system/$module`, where `$system` is the legacy system and `$module` is the module being rewritten, and runs the target stack's test command there. It shows the output, then fixes and reruns until the tests are green. The whole suite is run once before Step 4, the step in which the transformation notes are written.